Weighing many speed-ups on an eval produces material that the standard latency-optimization report for a Claude API workload does not already hold: decision rules fixed in advance, money approved and spent on measuring, and sets of changes tried on different model, effort and thinking settings. The measured search handles this without a new report format. It follows the usual skeleton and extends it with exactly two sections, named "the rules written beforehand" and "combinations by configurations".